**Do I have to maintain two allowlists, one for navigation and one for page requests?**

*I'm writing my own driver for Claude's browser toolset and don't want my rules drifting apart.*

One set of rules is enough. With the beta browser toolset in the Anthropic Python and TypeScript SDKs, your driver is the code that operates the browser. If it supports request interception, it has a request hook: the function your automation library calls ahead of each request. Put the rules in a plain function, for example `is_allowed(url)` in Python or `isAllowed(url)` in TypeScript, that returns a boolean. Have your URL policy (`url_policy` / `urlPolicy`, which checks `navigate` URLs) call it, and have the request hook call that very same function. You then write the rules once and both checks apply them.